**Q: Does sending something to a session in the Claude Platform's beta Bedrock API spin up its sandbox, or is there an exception?**

Sending events does try to start the sandbox, with one exception. Send Events is the endpoint that delivers events to a session:

```
POST /anthropic/v1/sessions/{session_id}/events
```

If the session has no sandbox running, this request tries to start one. The exception is a request that holds only `user.interrupt` events, which makes no such attempt. The word "only" matters here: a request that combines a `user.interrupt` event with an event of another type falls outside the exception, so it tries to start the sandbox when none is running.